**Q: My iPhone is set to "Ask each time" for sharing Claude voice recordings, but my Apple Watch has never once prompted me. Is it sharing without asking?**

It isn't. When you have a voice conversation with Claude on Apple Watch, the sharing choice you made on your iPhone is the one that applies. With "Ask each time" selected, the watch doesn't put the question to you, and as a result nothing is shared. Any recording is typically deleted within two days.

For background, sharing voice recordings with Anthropic is optional and offered on Free, Pro, Max, and Ultra plans to help improve voice mode and dictation. The text transcript of a voice conversation is saved in your chat history.